Opening a PDF, closing it, and getting or setting the view state are handled by four tools in one Claude marketplace plugin. Documents are opened with `open_document` and closed with `close_document`, while `get_view_state` and `set_view_state` concern the view state. These four are part of a set of 16 tools, all of which belong to the Nutrient PDF Editor plugin.